**Does `auto` give each tool a fixed safe/unsafe rating in Claude Managed Agents? I'd like to cache the verdict per tool name.**

A per-tool cache would be wrong, since the `auto` permission policy judges calls and not tools. For each call, the server considers the input and the session's content up to that point, so two calls to the same tool can be treated differently. One `write` call may go through while a later `write` call with another input is stopped.

Every call ends in exactly one of three outcomes. It runs when the server determines that it is safe, it is denied when the server evaluates it as high-risk, or it pauses for your approval when the server reaches no determination. A paused call is answered with a `user.tool_confirmation` event.